An input count of 3 tokens for a request that contains an entire novel looks wrong until the cache fields are checked. That value was reported on every turn of a prompt caching conversation with `claude-sonnet-4-5` in the Claude Cookbook (August 14, 2024), while about 187,000 further tokens were counted separately as written to or read from the cache. The Anthropic Python SDK exposes all three counts on the response:

```python
response.usage.cache_creation_input_tokens  # cache write
response.usage.cache_read_input_tokens      # cache read
response.usage.input_tokens                 # 3 on each turn of that run
```

A cached Claude API prompt is therefore larger than `usage.input_tokens` alone suggests.